Two brothers run a bicycle repair shop. One of them met a parts distributor while the other minded the counter, and the one who stayed behind needs to know exactly what delivery terms came up. A rough summary won't settle it; he wants to see the words.

The Areta plugin for Claude covers this case, provided that the memory has been shared. Areta turns conversations captured with a wearable into memories, and its listing in the Claude marketplace says that users can search two sets of them: their own, and those explicitly shared with them. Searches come with supporting transcript excerpts for checking the details. If the brother who attended the meeting captured it with his wearable and explicitly shared that memory, the other can search for it through Claude and read the excerpt to confirm what the distributor said.